Anthropic's versioning guarantee for the Claude API covers two things for any given API version (the value sent in the `anthropic-version` header): existing input parameters are preserved, and existing output parameters are preserved. Beyond those two points, Anthropic states that it generally will not break usage that follows the API as documented in the API reference. The word "generally" matters, since additions such as new optional inputs or new output values can still arrive within the same version.